Error handling for member removal in the Claude API should cover HTTP status 409. Of the four endpoint-specific errors of Remove User, the beta endpoint called with `DELETE /v1/organizations/users/{user_id}`, one uses 400, two use 403, and a single one uses 409. For that last case, the response body's `error.details.error_code` has the value `concurrent_membership_change`.